**What method and params struct should Go code use to fetch all members of an Anthropic organization without handling pages by hand?**

Call `client.Beta.Organization.Users.ListAutoPaging(ctx, params)`. It's the Go SDK's auto-paging method for members in the Admin API, Anthropic's API for organization management. The `params` argument is a value of type `anthropic.BetaOrganizationUserListParams`, and its `Limit` field takes a wrapped integer, `anthropic.Int(10)`:

```go
params := anthropic.BetaOrganizationUserListParams{Limit: anthropic.Int(10)}
users := client.Beta.Organization.Users.ListAutoPaging(ctx, params)
```

The returned pager is read with `.Next()` and `.Current()`, and it retrieves additional pages as you advance. Other Admin API param types in Go are named on the same pattern as `BetaOrganizationUserListParams`, so that type is a useful model when you move on to other organization resources.